A remote host can lack an AWS or Google sign-in that suits a Claude Desktop SSH remote session, and Claude Code on the host needs an inference credential that works there. With Claude Desktop 20.12914.0 or later, the app tells the user which command to run on the host or where to put the Google credentials file. These instructions appear on the card titled `Couldn't start Claude Code on <host>`, and the user should select **Try again** after following them.